**What changes if I add both a budget and an outcome to a workflow session?**

*Planning a Claude Managed Agents (beta) setup with dynamic workflows. Any timing surprises from those two features?*

There is one for each. If a workflow run ends while the session is paused at its budget, the agent's turn on the run's ending notice (what the server sends the agent after `workflow_run.status_ended`) is put off. It happens only after you raise or remove the budget, so your code has to handle `budget_reached` and can't just keep listening.

With an outcome defined, no evaluation starts while a run is running. The agent's turn on the ending notice can start one. Taken together, a session paused at its budget also delays any evaluation which that turn would have started.